**I'm evaluating Claude Desktop for a public sector deployment on Bedrock. If inference is in our cloud, does the app never contact Anthropic at all?**

Not quite. With Google Cloud's Agent Platform or Amazon Bedrock, Claude Desktop on third-party (3P) runs inference in your cloud tenant, so it operates inside whatever compliance boundary your provider and region give you. The desktop application itself, however, also connects to Anthropic-operated hosts. You can turn those connections off, but even with all of them off, some can remain: for the standard installer's downloads, the Enterprise Admin Console (one way to deliver the app's configuration), and optional features. Beyond those connections, your inference provider determines the deployment's compliance posture.